# Five mistaken assumptions about workflow run threads

In Claude Managed Agents (beta), a workflow is a program authored by the primary thread's agent. The server executes it as a workflow run, which creates session threads. The primary thread is the session-level event stream.

**"Run threads are invisible on the primary stream."** Each one sends `session.thread_created` there, including the run's `workflow_run_id`, followed by its running, idle and terminated status events. The `workflow_run.*` events come to the same stream, and so do cross-posted tool calls that need your client, as with any child thread.

**"The prompt is on the primary stream too."** It remains on the run thread's own stream. It is the first `agent.thread_message_received` there, written by the workflow, with the primary thread's ID in `from_session_thread_id` and no `from_agent_name` set.

**"The prompt is a good place to extract task details."** Its text carries no guarantee from the API. Don't parse it.

**"Some event holds the thread's return value."** None does. What you can learn is that the thread finished: its `session.thread_status_terminated` event on the primary stream signals this. The result handed back to the workflow goes unrecorded in events.

**"Listing events right after creation shows the start."** That list can come back empty, because the server writes the thread's first event after `session.thread_created`. Opening the stream later doesn't repair the gap, since a thread stream never replays earlier events. The reliable order is to open the stream, list the events next, and then skip every streamed event whose `id` was in the list.